# Annotated payload: the request that reopens a compacted thread

Threshold compaction (beta) lets the Claude Messages API summarize a conversation once its input tokens reach a trigger. On a message thread, an append-only conversation that the API stores, the client carries that summary into a fresh thread. Here is such a request for a trip-planning assistant on `claude-opus-5-6`:

```json
{
  "model": "claude-opus-5-6",
  "max_tokens": 16000,
  "cache_control": { "type": "ephemeral" },
  "system": "You plan walking holidays.",
  "thread": { "type": "create" },
  "context_management": {
    "edits": [{ "type": "compact_20260112", "pause_after_compaction": true }]
  },
  "messages": [
    {
      "role": "assistant",
      "content": [
        {
          "type": "compaction",
          "content": "Summary of the conversation: the user chose a five-day coastal route and asked about lodging."
        }
      ]
    }
  ]
}
```

**`thread`.** The type is `create`, so a new thread begins here.

**`system` and `tools`.** Both are sent again. This example defines no tools; a thread that has them includes `tools` in this body.

**`context_management` and headers.** The edit travels with two beta headers, `message-threads-2026-08-12` and `compact-2026-01-12`. All three belong on every request of a thread, beginning with its create request. They are fixed fields, so nothing in them may vary later, not even a `trigger` value.

**`messages`.** The opening entry has the `assistant` role and one block. Server tool blocks that arrived beside the summary stay out, as does everything older. Any `tool_result` blocks sent in the request that reached the trigger are already reflected in the summary. No `user` message is required.

**Optional tail.** Recent turns can follow the `assistant` message word for word, provided that the list ends with a `user` message. On models with preserved thinking, remove the `thinking` and `redacted_thinking` blocks from those turns first.